**What fields does a web fetch result block need when I put it in my messages array?**

*I'm building request bodies by hand for the beta Messages API and want to include the result of a web fetch. What's required?*

On the beta Create a Message endpoint (`POST /v1/messages`), the block has `type: "web_fetch_tool_result"` and sits in the content array of a user message. Besides `type`, two fields are required: `content` and `tool_use_id`. The fields `cache_control` and `caller` are optional.

The `content` field takes one of two shapes. A successful fetch is a `web_fetch_result` object. A failed fetch is a `web_fetch_tool_result_error` object, which carries an `error_code`. Check the inner `type` value to tell them apart, because the outer block type is `web_fetch_tool_result` in both cases.